`assets/eval_review.html` is the HTML template that the skill-creator skill, in Anthropic's claude-plugins-official GitHub repository, uses to show the user the eval set, the test queries for optimizing a skill's description. Claude reads the template and replaces three placeholders. `__EVAL_DATA_PLACEHOLDER__` becomes the JSON array of eval items, with no quotes around it because it is a JavaScript variable assignment. `__SKILL_NAME_PLACEHOLDER__` becomes the skill's name, and `__SKILL_DESCRIPTION_PLACEHOLDER__` becomes its current description. The result is written to a temp file and opened, for example:

```bash
open /tmp/eval_review_<skill-name>.html
```